**MCP sign-in and a provider that accepts one port**

Sanjay connects Claude Code to his company's ticketing system through an MCP (Model Context Protocol) server that requires signing in. The provider behind the sign-in accepts just one local port. After he updated Claude Code, signing in no longer completed.

Claude Code 2.1.341 (December 9, 2026) changed how MCP sign-in picks its local port, so the port it chooses may not be the one that a strict provider expects. The release gave the remedy: if your provider accepts only one port, set it with this flag:

```
--callback-port
```

Sanjay looks up the port that his provider accepts, sets it with `--callback-port`, and signs in to the MCP server again.